`@modelcontextprotocol/sdk`, the official TypeScript SDK, is the default framework choice in Phase 4 of the `build-mcp-server` skill from the mcp-server-dev plugin. It serves TS/JS developers building Model Context Protocol (MCP) servers. The skill's stated reasons are that it has the best spec coverage and is first to get new features. It is one of two frameworks the skill tells Claude to recommend, the other being FastMCP 3.x for Python.